**Zoom OAuth user scopes**

`user:read`, `user:read:admin` and `user:write:admin` are the three user scopes in the list of common Zoom OAuth scopes given by the authentication-flows guide of the partner-built Zoom plugin for Claude. A scope is a permission that an app requests. `user:read` lets the app read a user profile. `user:read:admin` is an admin scope for reading all users, and `user:write:admin` is an admin scope for managing all users.